**Using Zoom RTMS on Windows, Intel Macs or linux-arm64**

Developers on Windows, on an Intel Mac (darwin-x64) or on linux-arm64 are directed to a manual WebSocket implementation for Zoom RTMS. The reason, as the Zoom plugin's RTMS troubleshooting guide reports it, is that those three platforms are not yet supported and installation fails there. Only Apple Silicon Macs (darwin-arm64) and linux-x64 machines appear on the guide's currently supported list for the Zoom RTMS SDK.